Owen wants to chart how his calendar tools perform from week to week, so he needs to know which values each test run produces.

In the Claude Cookbook "Tool evaluation" notebook (September 10, 2025; Python, `claude-sonnet-4-6`), `evaluate_single_task` returns one dictionary per task:

```python
return {
    "prompt": task["prompt"],
    "expected": task["response"],
    "actual": response,
    "score": int(response == task["response"]),
    "total_duration": duration_seconds,
    "tool_calls": tool_metrics,
    "num_tool_calls": sum(len(metrics["durations"]) for metrics in tool_metrics.values()),
    "summary": summary,
    "feedback": feedback,
}
```

`expected` comes from the evaluation file, while `actual` is the agent's extracted answer. `total_duration` covers the whole task in seconds. `tool_calls` holds a count and a list of durations for each tool, and `num_tool_calls` totals the calls across all tools. Owen plots `score`, `total_duration` and `num_tool_calls`, and he reads the agent's `summary` of its steps and its `feedback` on the tools whenever a score drops.